Whether a change to the Anthropic SDK for PHP reaches Packagist without manual work depends on how the change was made. When it bypasses the automated route, a manual release may be wanted. Automatic publishing to Packagist is expected for changes that go through what the CONTRIBUTING.md of anthropics/anthropic-sdk-php calls the automated release PR pipeline.